The Python SDK method `client.beta.organization.claude_tag.bundles.repositories.update` takes a Claude Tag Bundle's ID plus `repositories`, `read_only_repositories`, or both. Each list in the request replaces the stored one entirely, so an entry that you omit is removed. A list that's absent from the request stays as it was. This call, part of the beta Claude Tag API for Claude Enterprise organizations only, overwrites the write access list and keeps the read-only list:

```python
client = anthropic.Anthropic()

result = client.beta.organization.claude_tag.bundles.repositories.update(
    "capp_011CZkZjLP1cWxj5EtMmdgbq",
    repositories=["acme-labs/*", "acme/web"],
)
```